"Create-only" describes when a `budget`, the hard spend cap on a session, can be added in Claude Managed Agents (beta `managed-agents-2026-04-01`): solely in the `POST /v1/sessions` request that creates the session. Two kinds of session therefore stay uncapped. One is a session whose creation body had no `budget` at all. The other had a cap that was later removed by posting `{"budget": null}` to `/v1/sessions/$SESSION_ID`; removal is one-way, so that budget can never be re-added. A cap that still exists can be changed, provided the new figure exceeds the consumed list cost.